One agent in the multi-agent support-desk example of anthropics/single-agent-loop-kit had to become the single loop. The 2026-10-09 plan, `PLAN.md` in the as-tool example run, chose the agent through which all requests already pass and which already produces the final reply to the customer. Pointing to `app/orchestrator.py:65-92` and `router.md:25`, and with high confidence, it named the router and labelled it with the verdict `main`.